**A Claude Code flag that depends on a Claude account**

Being signed in with a Claude account is a precondition for one of Claude Code's command-line flags. A user who hasn't signed in that way and passes the flag anyway gets an error naming both the flag and the requirement: `--desktop requires signing in with a Claude account`. The flag in question is `--desktop`, and the account type it calls for is a Claude account.